**Choosing a credential for developers who work in WSL**

Developers who need Code sessions inside Windows Subsystem for Linux (WSL) can't get them from a Claude Desktop deployment that authenticates to Claude Platform on AWS with a named AWS profile, because the app refuses WSL sessions under that method. The replacements are an API key or a helper script that prints the key. In the app's configuration window, the refused method is the **Credential kind** named **Cloud vendor profile**.